Before each sales call, Priya's reps have about ten minutes, and she wants her team of Claude agents to fit its account research into that window.

A latency budget, described in the Claude Cookbook recipe "Multi-agent teams under latency pressure and budgets" (Python), suits a known time allowance. The recipe already appends a shared clock line to each agent's newest user message. With a budget, the line carries a second number: `[elapsed 252s / 600s]`. No prompt text explains it, so that number is all any agent is told about the budget, and the team is meant to pace itself against it.

The budget is given in seconds and is only displayed. The code never enforces it, so reaching 600 seconds does not stop a run. The recipe's default model is `claude-fable-5-1`, and the approach has not been fully tested on Claude Opus 5 and earlier models.